`terminated` is the status an archived workflow run thread shows in Claude Managed Agents (beta), and the thread remains in the thread list with it. The server archives each thread of a run (an execution of an agent-written program) no later than the run's end. It can do so earlier, once the thread returns its result or the run finishes with it. A thread that is still running or waiting on your client at that point is stopped by the server first. You don't need to archive these threads yourself.